# Troubleshooting: auto-connect fails after an MCP server's URL was edited

**Symptom.** Members lose access to an MCP server that uses enterprise managed authorization (auto-connect) with Claude-issued auth, where Claude issues the identity assertion. In the Claude Compliance API feed (GET `/v1/compliance/activities`), `mcp_server_managed_auth_token_exchanged` activities show `error_type` "identity_assertion_refused".

**What the error means.** No identity assertion could be issued for that user and server, so the request was refused before a token exchange was attempted. This type appears when access that a user already had could not be renewed and, depending on the reason, on first connection. `error_subtype` names the reason.

**Read the subtype.** Four codes concern the authorization server:

| `error_subtype` | Meaning |
|---|---|
| "audience_not_pinned" | No authorization server is confirmed for the MCP server, for example because its URL was changed. |
| "audience_changed" | The authorization server's issuer identifier is no longer the confirmed one. |
| "audience_invalid" | Claude does not issue assertions for that issuer identifier, for example because it is not a plain https URL on a public host name. |
| "audience_anthropic_host" | The issuer identifier is on a host that Anthropic controls. |

**Confirm the cause.** For "audience_not_pinned", look at `authorization_server_issuer` on the server's `mcp_server_managed_auth_updated` activities. With Claude-issued auth, assertions go only to the authorization server that an administrator confirmed, and this field is null after a URL change until an administrator confirms one again. An `mcp_server_updated` activity, which records that the server's configuration was updated, can help place an edit in time.

**A limit to expect.** `mcp_server_url` on `mcp_server_managed_auth_updated` cannot reveal an edit to the path alone. It holds only the origin (scheme, host and port, without the default port). It is null when unavailable and on activities recorded before the field was limited to the origin.